A 3x improvement in design satisfaction showed up in the ratings that users gave to asset quality inside one sales-asset app. The starting point for the comparison was late January 2026, when Claude Opus became the product's default model. The company that measured and reported this result is Mutiny, the North American software startup that builds pitch decks, deal rooms and business cases for go-to-market teams.